Priya inherited a desktop app that lets her company's trainers join Zoom meetings from inside an Electron window, and she wants to know where Zoom's own documentation might mislead her before she touches anything. The Zoom plugin for Claude, kept at partner-built/zoom-plugin in the anthropics/knowledge-work-plugins GitHub repository, has a page for this. Inside its Meeting SDK skill for Electron sits a troubleshooting page titled "Deprecated and Contradictions". It records four issues observed from crawled Zoom docs and the provided SDK package context: contradictory guidance on which Electron version to use, modules flagged as deprecated, caveats about feature availability, and a caveat about the Python build toolchain. Each issue comes with a recommended action, so Priya can read the four entries as a checklist before planning her changes.